**Q: Can Claude Code research a topic across the web and give me something with citations, or is it strictly for code?**

It can. Run `/deep-research <question>` inside a Claude Code session. This command is a workflow that fans out web searches on your question, fetches the sources, cross-checks them, and synthesizes the findings into a cited report. Put the question directly after the command name, since the text that follows becomes its argument:

```
/deep-research how do the main JavaScript bundlers handle tree shaking?
```

The command has to be the first thing in your message for Claude Code to recognize it.